The compensation range field is one of the items that the job-post-builder skill, in Anthropic's Small Business plugin, collects during role intake, the phase that gathers details about a position before writing begins. Claude asks for the salary band if the user has one. The skill also tells Claude to flag that the range needs sign-off from HR or legal.